A support-desk programmer names each conversation with a research agent after the ticket title, such as `printer jam #12`, and his requests come back with status 400. The cause is the naming rule of the research-agent hosting server in Anthropic's claude-cookbooks repository (`claude_agent_sdk/hosting/`). The `session_id` in `POST /sessions/{session_id}/messages` must match this regular expression, and an invalid value returns a 400:

```
^[A-Za-z0-9][A-Za-z0-9_-]{0,63}$
```

The first character must be a letter or digit. It may be followed by up to 63 letters, digits, underscores or hyphens, which makes 64 characters at most. His ticket title fails because spaces and `#` are outside that set, and an ID like `_draft` fails because it starts with an underscore. An ID such as `printer-jam-12` matches.